**Q: What was Thomson Reuters looking to do next with Claude?**

At the time of Anthropic's case study, Thomson Reuters was exploring two directions: agent frameworks for complex tax workflows, and computer vision capabilities to help its editorial teams curate content more efficiently. CTO Joel Hron explained the second one: "Our editorial workforce spends significant time building and curating content—we see tremendous potential to accelerate these processes with Anthropic’s computer vision and tool use capabilities." Both were described as areas under exploration as the company continued to expand its use of Claude.